`session.error` events, the Inspector's **Tools** tab and system-prompt logging instructions are three debugging aids for Claude Managed Agents (beta). A session reports its errors through `session.error`. The **Tools** tab, in the side panel of the Claude Console's session viewer, shows each tool's failures, which often account for unexpected behavior. Logging instructions added to the system prompt have the agent summarize what it did and what it found.